A tax-preparation firm on Claude Enterprise studies staff usage minute by minute during filing week. Its old job sent a start date, no end date and one-minute buckets in a single call to the legacy `usage_report`. The developer is now moving it to `/v1/organizations/analytics/usage`.

Legacy `usage_report` and `cost_report` permitted that call: `ending_at` was optional with `bucket_width`, and `1m` buckets could span up to 31 days. The Usage and Cost Analytics API (beta) is stricter on both points. Setting `time_bucket_width` makes `ending_at` required, and a `1m` request covers at most 24 hours. The week becomes seven requests like this one in Python:

```python
rows = client.beta.organization.analytics.usage.list(
    starting_at="2026-09-01T00:00:00Z",
    ending_at="2026-09-02T00:00:00Z",
    time_bucket_width="1m",
    group_by=["model"],
    limit=1000,
)
```

Each following request moves both dates forward by one day.